**When a model refuses a request, I'd like to try a second model automatically. I assumed the Rust client had middleware for this. How do I turn it on?**

There is nothing to turn on, because the Claude API Rust SDK (the beta `anthropic` crate) doesn't include refusal fallback middleware. The replacement is server-side `fallbacks`, where the switch to the fallback model is handled on the server instead of in your client.

Availability depends on the platform. If the one you use has no server-side `fallbacks`, the retry becomes your job: detect the refusal in your Rust code and send the request again to the fallback model yourself.